The arguments dictionary that a Python MCP (Model Context Protocol) client passes to `get_prompt` should contain the keys that the server's prompt function expects. The MCP server hands the entries to that function as keyword arguments, which lets dynamic content be inserted into the prompt template. For a server function declared as `def format_document(doc_id: str):`, the expected key is `doc_id`:

```python
result = await self.session().get_prompt(prompt_name, {"doc_id": "plan.md"})
```